A marketing agency is moving its writers from claude.ai to Claude Desktop on third-party (3P), and the writers want to bring their claude.ai data along. Dele, the administrator, needs a firewall change request that works the first time.

The feature is Import from claude.ai, which is enabled by `claudeAiImport` with `enabled` set to `true`. The app's **Egress** list can leave out its hosts, so Dele lists them himself:

* `claude.ai`
* `assets-proxy.anthropic.com`
* `captcha.claudeusercontent.com`
* `hcaptcha.com` and `*.hcaptcha.com`
* `challenges.cloudflare.com`
* `api.anthropic.com`
* `storage.googleapis.com`

If the writers sign in to claude.ai with single sign-on, the request also needs `api.workos.com`, `auth.workos.com`, and `sso.claude.com`. Import uses these hosts only while a user signs in to claude.ai and fetches an export in the import wizard, and importing a downloaded export file needs none of them.